The expansion tracker written by the international-expansion skill, part of the employment-legal plugin in Anthropic's claude-for-legal repository, has five fields that record the state of the project:

```yaml
strategic_commitment: [testing / long-term]
eor_or_entity: [EOR / entity / undecided]
outside_counsel_engaged: [true / false]
pe_risk_flagged: [true / false]
last_updated: [ISO date]
```

EOR stands for employer of record, and the "pe" in `pe_risk_flagged` refers to permanent establishment risk. Two of the five fields are true/false values, two take a fixed choice, and one is an ISO date.